**Asking the Claude API for a summary when you choose**

Hannah builds a chat assistant for a property management company. She once wrote her own "please summarize everything so far" prompt, and she wants to control exactly when a long conversation gets condensed.

On-demand compaction on the Claude API (beta) fits this. Compaction condenses earlier turns into a summary that takes their place, and on demand means a separate request returns that summary. In the Python SDK she calls `client.beta.messages.create` with the conversation's messages, the beta `compact-2026-09-04`, and the `compaction` parameter. Here `shared` holds the parameters that every request on the conversation uses, such as the model and system prompt:

```python
summary = client.beta.messages.create(
    **shared,
    messages=history,
    betas=["compact-2026-09-04"],
    compaction={"type": "summarize"},
)
```

Because the call stands apart from the chat turns, Hannah can send it in the background, and then no turn waits for the summary.